A `JsonField` in the Anthropic Java SDK, which holds a response property's raw JSON value, can be inspected in three branches.

```java
JsonField<String> id = client.messages().create(params)._id();

if (id.isMissing()) {
    // absent from the JSON response
} else if (id.isNull()) {
    // set to literal null
} else {
    Optional<String> jsonString = id.asString();
    Optional<MyClass> myObject = id.asUnknown().map(value -> value.convert(MyClass.class));
}
```

`client` is an `AnthropicClient`, `params` is a `MessageCreateParams` and `MyClass` is your own type. In the last branch, `asNumber()` and `asBoolean()` are other available readers. The `asUnknown()` line tries to deserialize a value that isn't the documented type.